Replying within an existing chat thread in a Zoom meeting requires the thread's ID. A Windows app using the Zoom Meeting SDK attaches it to the outgoing message through the builder method `SetThreadId(const zchar_t*)` before building and sending. As for where the ID comes from, the chat example in the partner-built Zoom plugin for Claude says to get it from the chat message object, by way of `IChatMsgInfo::GetThreadID()`.

```cpp
builder->SetThreadId(threadId);  // from IChatMsgInfo::GetThreadID()
IChatMsgInfo* msgInfo = builder->Build();
if (msgInfo) {
    g_chatController->SendChatMsgTo(msgInfo);
}
```